`{type: "<level>"}` is the object spelling of `effort` in a Managed Agents (beta) `model` config object, and a plain level string is the other accepted spelling. The levels are `low`, `medium`, `high`, `xhigh` and `max`. The field goes inside `model`, alongside `id`, so the model has to be written as an object. These two lines give Claude Opus 5.6 the same level:

```python
model={"id": "claude-opus-5-6", "effort": "xhigh"}
model={"id": "claude-opus-5-6", "effort": {"type": "xhigh"}}
```